**My API test for the self-hosted Agent Proxy fails from my laptop. Does that mean our Agent Proxy key is bad?**

Not necessarily, because your laptop may be the wrong place to test from. Check the Anthropic API and the Agent Proxy key from the machine that runs the self-hosted Agent Proxy. An environment can have an address list, `allowed_source_cidrs`, that limits it to the outbound addresses named there, such as the proxy's address and an orchestrator's. A check from a computer that isn't on that list doesn't show you what the proxy itself experiences. If an address needs to be added to the list, ask the organization admin who set it, or contact your Anthropic account team.